**I'm writing up the history of our document pipeline. When could the Claude API first take PDFs, and was that limited to certain models at the start?**

It was limited at first. Anthropic added PDF support on November 1, 2024 for use with the new Claude Sonnet 3.5, the upgraded version released the previous month. On November 13, 2024, support was extended to all Claude Sonnet 3.5 models. The third date for your write-up is December 17, 2024, when PDF support became available in the Claude API without a beta header. As for what the feature does, it processes PDFs to analyze both the text and the visual content within a document, not the text alone.